Priyanka leads a platform team that has outgrown its single-command Claude Code add-on. She now needs deployment commands, specialist agents and connections to outside systems in one package, and she wants to see a large one laid out before she starts.

Anthropic's GitHub repository anthropics/claude-plugins-official has such a model. The plugin-dev plugin there contains the plugin-structure skill, which gives guidance on Claude Code plugin architecture and directory layout. Among its examples is the "Advanced Plugin Example" in `examples/advanced-plugin.md`. It describes itself as "A complex, enterprise-grade plugin with MCP integration and advanced organization."

The sample plugin is named enterprise-devops. It is an illustration with placeholder details such as company.com addresses. Priyanka can read its full directory listing and then the contents of files such as `plugin.json`, `.mcp.json` and `commands/ci/build.md`.